A developer after the pricing benefits of cached prompts on the Claude API adds `cache_control` to requests, which is how prompt caching is controlled. Getting those benefits takes some care. Check which changes invalidate the cache, how concurrent requests should be timed and which cache durations are on offer. The cache can also be pre-warmed, though pre-warming does not accept everything, so review what it rejects.